`typed-artifacts/` is the folder in the application-data directory of Claude Desktop on third-party (3P) for designs and slide decks, the comments on them, and the design systems that users added on the computer. It retains the files of up to 20 of the newest saves of each design or deck. In Claude Desktop 20.10192.0 or later, the same applies to each design system. Because older saves stay, these files can include content that users have since removed.